Clara teaches chemistry and wrote a plugin that builds quiz questions. She knows a good quiz when she sees one, yet she has never written scoring criteria for software.

Running `claude plugin eval init` in a terminal, from the plugin's root folder, opens an interactive Claude Code session for an authoring interview. In it, Claude does five things:

1. Reads the plugin.
2. Asks Clara what the plugin should do well.
3. Proposes cases (test scenarios) and graders (the checks that score them).
4. Writes the case files.
5. Runs the cases and reviews the grades with her, to check that the graders score the way she would.

The command requires Claude Code v2.1.269 or later.